**Where to run the full test suite**

Expensive verification like a complete test run fits at commit time or on the pull request, not after every edit that Claude Code makes. The reason is frequency: implementation work consists largely of file edits and shell commands, and a hook fires on every action it matches. What suits a build-phase hook is a quick check limited to the one file that just changed.